# Questions About Building a Claude Plugin for Your Own Organization

**We don't want a public listing. Does that change what goes in the plugin?**
No. You make the same choices about an MCP connector, skills, commands, agents, and UI as a developer who lists publicly. What differs is distribution: you deliver the result as a custom connector and an organization plugin instead of through the Claude directory.

**Do we need both a connector and skills?**
Most plugins for a product have both, packaged together. The MCP connector lets Claude reach the product, and the skills make Claude use it the way you intend. If your connector offers just a few well-named tools that Claude can use without guidance, skills may be unnecessary.

**How do colleagues get a connector whose server isn't in the directory?**
When a plugin references an MCP URL that isn't in the directory, that URL is first added as a custom connector from the plugin's page, and it is labeled as custom from then on. On Team and Enterprise plans, an Owner adds the connector for the organization. Members then connect using their own accounts.

**Where can people use our product once this is set up?**
The connector points at a remote MCP server that you build and host. After that server is live, people can use the product in chat on web, desktop, and mobile, in Cowork, and in Claude Code.